**My settings already name a default agent. I assumed I'd have to edit the settings to use a different one for today's work. Is there a quicker way?**

There's no need to edit anything. Claude Code's `--agent` flag specifies the agent for the current session, and it overrides the `agent` setting:

```bash
claude --agent my-custom-agent
```

Here the session runs with `my-custom-agent`, whatever your `agent` setting says. Take care with the spelling, since a similar flag does a different job: `--agent` (singular) selects the agent for the session, while `--agents` (plural) defines custom subagents from JSON.